Old reminders can stay in a Claude API transcript at zero input-token cost once they have been cleared. They still belong to the prompt prefix, the leading content on which prompt caching matches, so the application should keep sending them. A reminder gets this one-turn lifetime when it is a mid-conversation `role: "system"` message marked `clear_at: "next_user_message"`. Using it takes the `mid-conversation-system-clear-at-2026-08-21` beta plus a model and platform with mid-conversation system message support.

```json
{"role": "system", "content": "Check the last result for errors.", "clear_at": "next_user_message"}
```